**Getting more than 20 groups per page**

When a request for the RBAC Groups that have Claude Code managed settings gives no page size, the page size is 20. A Claude Enterprise organization with many groups can raise that to as much as 100, or lower it to as little as 1. The control is the optional `limit` query parameter of this beta Claude Code Managed Settings API endpoint:

```
GET /v1/organizations/claude_code/managed_settings/rbac_groups?limit=100
```